An on-call engineer at a food-delivery company is woken because a nightly job can no longer trade its identity token for Anthropic access. The rule it relied on has also vanished from her Terraform listing.

Both symptoms fit an archived rule. In the `anthropic_federation_rules` data source of the Anthropic Terraform provider (public beta), a federation rule whose `archived_at` field is set is archived and rejects token exchange. The data source returns archived rules only when `include_archived` is true, and that argument defaults to false, so a plain listing leaves them out. She can check by turning it on:

```hcl
data "anthropic_federation_rules" "with_archived" {
  include_archived = true
}

output "archive_status" {
  value = { for r in data.anthropic_federation_rules.with_archived.items :
    r.id => r.archived_at }
}
```

A value beside the rule's ID confirms that it was archived.